**Q: A channel shared across our whole Slack Enterprise Grid has Claude in it, but my Claude Tag lookup by workspace comes back empty. Where could it be?**

It might be stored under the Grid's own Slack ID. In the Claude Tag API (beta, for Claude Enterprise organizations), a channel shared with a whole Grid can be stored under that ID instead of a workspace's ID. The Grid's ID is its Slack org ID, which starts with `E`. On such a channel, that value appears as `slack.workspace_id`.

To get those channels, call List Slack Channels with the Grid's ID as `slack_workspace_id`. The parameter is named `slackWorkspaceId` in the Java SDK, `slackWorkspaceID` in PHP, and `SlackWorkspaceID` in C# and Go.